**Q: I've been assuming that the Zoho Books plugin in the Claude marketplace has a tool for creating estimates, just like it does for sales orders. True?**

Not according to its listed tools. For estimates, the Zoho Books plugin in the Claude marketplace names only `update_estimate` and `delete_estimate`, and no tool for creating an estimate appears. Sales orders get a different mix of three tools: `create_sales_order`, `list_sales_orders` and `delete_sales_order`. Comparing the two groups, sales orders have create and list tools that estimates lack, estimates have an update tool that sales orders lack, and both have a delete tool. Anthropic does not control which tools developers make available and cannot verify that they won't change.